**Running two Managed Agents environments on one Kubernetes cluster**

Two Claude Managed Agents environments can share a Kubernetes cluster for their self-hosted sandboxes, provided each one gets a separate namespace. Prepare the new namespace with the same labels as the existing one, a Secret that belongs to it alone, and a certificate named for the Service address in that namespace. The same settings file then serves both environments. What creates the second set of sandboxes is another release of the Helm chart `cma-sandboxes`, installed into the new namespace with `helm install`. EKS clusters add one condition: each release after the first passes `--set runtimeClass.create=false` on install and on upgrade.